**I heard every Bedrock customer has to redo their streaming code for Claude Platform on AWS. True for us on `bedrock-mantle`?**

No, the streaming format stays put for you. Claude in Amazon Bedrock (`bedrock-mantle`) streams with SSE (server-sent events), and Claude Platform on AWS streams with SSE as well, the same format as the Claude API.

What you heard describes teams on the other integration, Claude on Amazon Bedrock (`bedrock-runtime`, home of InvokeModel and Converse). Their streams arrive as AWS EventStream, so they must switch to reading SSE when they migrate. If your company runs services on both integrations, only the `bedrock-runtime` ones face a change of streaming format.